Getting the right skill loaded before Claude begins any work on a Falcon Fusion workflow is the job of a hook that detects workflow intent. It is called the skill router hook. This hook is one component of CrowdStrike Falcon Fusion, the Claude marketplace plugin that supplies skills for authoring, deploying and executing Fusion workflows.